Priya runs recruiting for a logistics company and wants to finally understand why a trait shared by most of her best hires might predict nothing. She has a habit from other tools: she ends every message with "and remember to use my spreadsheet" and "don't forget I want three deliverables." Her messages are getting long, and half of each one is repetition.

With Claude Opus 5.5 in Claude, those reminders aren't needed for this kind of learning session, in which Claude diagnoses a misconception and then builds lessons around it. Priya can put her requirements in the first message: the concept she's stuck on, the interactive lesson, workbook and concept map she wants, and the attached export to build from. She says it once, drops the "and remember to..." lines, and spends later messages answering Claude's diagnostic questions.